**How to store Claude progress update blocks in conversation history (Python)**

An agent on the Claude API using a model such as `claude-mythos-5-2` receives progress updates (beta), which are notes that introduce tool calls. Each one is a separate `thinking` block with a signature that belongs to it alone. Updates turn up with or without interleaved thinking, and both can share a response.

**1. Separate display from storage.** With thinking `display: "updates"` and the `thinking-display-updates-2026-08-18` beta, read the text without changing the list:

```python
INTERRUPTED = "This part of the response was interrupted before it finished."

def status_lines(content):
    return [b["thinking"] for b in content
            if b["type"] == "thinking" and b["thinking"]]

def was_interrupted(content):
    if not content:
        return False
    last = content[-1]
    return last["type"] == "thinking" and last["thinking"] == INTERRUPTED
```

**2. Store the whole block.** The visible string merely summarizes the note, typically in a sentence or two, though the length varies. Returning the block hands Claude the entire note. That entire note is also what `usage.output_tokens` counts; `thinking_tokens` excludes it.

**3. Expect a stand-in block after an early stop.** If generation halts on `max_tokens`, `model_context_window_exceeded` or `stop_sequence` shortly after a tool call or result, the last block may be an update that represents the unfinished work. The exact match in `was_interrupted` works for `"updates"` and `"summarized"`. It fails for `"omitted"`, where the block is empty, and for `"titles"`, which adds a newline. Turning on Resumable Messages means no such block is produced.

**4. Continue without edits.** Send the assistant message back as received, stand-in block included. Follow it with a `user` message that holds one `tool_result` per `tool_use` block in that assistant message.